**`prefix_binding_mismatch` causes that a comparison can miss**

`prefix_binding_mismatch` normally traces back to a visible difference in `system`, `tools`, or `messages`. The Claude API reports it in `input_transformations`, with the beta header `thinking-binding-controls-2026-08-01`, when the content before a thinking block isn't what the block recorded. If your comparison finds nothing, check three other things:

* an image or document URL whose content changed
* an MCP server whose tool list changed
* a thinking block that was left out, moved, or put back